"If nobody clicks approve, it will time out eventually," reasons the developer of a group-travel planner. Her agent asks permission before certain steps, and a trip organizer has just closed the approval pop-up without choosing. An hour later the organizer types a new request about hotels, and nothing happens.

In Claude Managed Agents, a tool call whose event has an `evaluated_permission` of `ask` is paused for confirmation. It waits indefinitely until the client answers with a `user.tool_confirmation` event, so no timeout clears it. Without async tools, the paused call also blocks new messages to the session, the single run of the agent. That explains the unanswered hotel request.

The planner needs to treat a closed pop-up as an open question. It can show the prompt again or apply its own rule, but the call stays paused until `user.tool_confirmation` is sent.